A Verified listing in the Connectors Directory determines which embedded sites an MCP App can show in Claude. An embedded site is a website that the app loads in an `<iframe>` inside its view. For a directory connector with a Verified listing, the site loads only when the listing allows its origin, and each origin has to be allowed. If the developer declares a new origin, it can't load until the listing allows that one as well.